To learn whether Anthropic has switched on zero data retention for a Claude Console organization, request that organization's effective settings from the Compliance API with `GET /v1/compliance/organizations/{organization_id}/settings`. The answer is the entry in the `settings` array named `api_zero_data_retention_enabled`, a true/false flag reported for Claude Console organizations. A workspace that carries a retention setting of its own might not be governed by this value, and that workspace setting is not reflected in it.